**`state: disabled` in Update Compliance Settings**

Sending `disabled` as `state` to the Claude API endpoint `POST /v1/organizations/compliance_settings` turns off the Compliance API and also stops the capture of organization activity events. Access Transparency events are the exception. They continue to be captured while the Compliance API is disabled, and the Compliance API activity feed returns them after it is enabled again. The request can be refused with HTTP 400 if the organization has a feature that requires the Compliance API.

```json
{
  "state": {
    "type": "disabled"
  }
}
```